**Q: To change someone's role on a Zoom Docs file, do I have to remove them and add them back? I figured there was no update call.**

An update call exists. The Zoom Docs API addresses one collaborator at `/docs/files/{fileId}/collaborators/{collaboratorId}`, and the Zoom plugin's reference in Anthropic's knowledge-work-plugins repository lists two methods on that path. PATCH modifies the collaborator's role on the file, with the operation ID `ModifyCollaboratorRole`. DELETE takes the collaborator off the file, with the operation ID `RemoveACollaborator`.

```
PATCH  /docs/files/{fileId}/collaborators/{collaboratorId}
DELETE /docs/files/{fileId}/collaborators/{collaboratorId}
```

Use PATCH for a role change and DELETE when the person should be removed.